**Worked example: a small marketplace built with the Bubble MCP**

Suppose a founder wants a marketplace for handmade ceramics and uses Claude with the Bubble MCP, Bubble's beta connection for building apps from Claude. The founder writes requests in ordinary language. The tool names paired with each request below come from Bubble's Claude marketplace listing and show which part of the toolset concerns that kind of work.

The first request is for a new app. Tools at the app level include `check_app_name`, `create_app` and `create_branch`.

Next the founder supplies a Figma file and asks Claude to match its design. A screenshot would also serve, since Claude can be asked to match either one. Interface tools include `create_element`, `create_mobile_view`, `create_color_token`, `create_font_token` and `assign_style`.

The marketplace needs to store products and sellers, so the founder describes that information. The data tools are named `create_data_type`, `create_field`, `create_option` and `bulk_create_things`.

Then the founder explains what should happen when a buyer presses a purchase button. Logic tools include `create_event`, `create_action`, `create_conditional`, `create_custom_state`, `create_global_expression` and `change_workflow_item_type`.

Finally the founder asks Claude to connect the app to Stripe. Connecting to other services is one of the requests Bubble lists, with Stripe and the user's own API as its two examples. The tools named for API work are `create_api_call` and `create_api_collection`.